**Two ways out of an instant MCP tunnel outage, and its cause**

An Owner (Owner or Primary Owner) adding a certificate authority (CA) back, or an operator replacing it: those are the two ways requests recover on a Claude Enterprise MCP tunnel install whose CA was withdrawn while in use. The failures begin immediately, with no delay in which to notice the mistake. The action behind them is CA revocation, so it comes last, once a check has shown that none of the tunnel's installs relies on that CA. Research preview tunnels follow these instructions only from release 3.0.0 on.